An app owner who wants an iterative improvement loop to run mostly unattended first needs a reason to trust it. For a Claude-powered app tuned round by round against a fixed eval (hill-climbing), that trust comes from agreeing on three things up front: which files and knobs are in scope, laid out as a table; who applies the changes; and how the loop will be run, in a brief paragraph. Together these form the hill-climbing plan, which is produced by default and approved before any edits start.